**Q: On my Mac, Claude Code says some saved sign-ins can't be read from the keychain. I unlocked it and tried again, and it still fails. Is logging out harmless?**

Logging out is the next step, but it has a side effect: it also signs you out of MCP servers and plugins. The message itself carries that warning:

```text
Couldn't save your login. Some saved sign-ins can't be read from your Mac's keychain. Unlock it if it's locked, then try again. If it keeps failing, run /logout or claude auth logout, then log in again. Logging out also signs you out of MCP servers and plugins.
```

Run `/logout` inside Claude Code, or `claude auth logout` in your shell, and then log in again.